Trail wardens for a hiking club publish a written condition report and a JSON file of waypoints through a Model Context Protocol (MCP) server. The club's Python tool should have Claude summarize the report right away and should upload the waypoints as a file.

Two client-side MCP helpers in the Anthropic Python SDK (`anthropic[mcp]`, Python 3.10 or later) cover these uses. Both take a resource from `read_resource`. `mcp_resource_to_content` yields a content block for a user message, and `mcp_resource_to_file` yields a file object for upload. Below, `mcp_client` is an initialized MCP `ClientSession` and `client` is `AsyncAnthropic()`.

```python
from anthropic.lib.tools.mcp import (
    mcp_resource_to_content,
    mcp_resource_to_file,
)

resource = await mcp_client.read_resource(uri="file:///path/to/doc.txt")
response = await client.beta.messages.create(
    model="claude-opus-5-6",
    max_tokens=1024,
    messages=[
        {
            "role": "user",
            "content": [
                mcp_resource_to_content(resource),
                {"type": "text", "text": "Summarize this document"},
            ],
        }
    ],
)

file_resource = await mcp_client.read_resource(uri="file:///path/to/data.json")
uploaded = await client.files.upload(file=mcp_resource_to_file(file_resource))
print(uploaded.id)
```

The upload result exposes the file's `id`.